# Pre-send checklist: betas and origin of a fallback credit retry

Run through these checks before sending a `fallback_credit_token` on a retry. The token comes from a refused Claude request under the fallback credit beta, and redeeming it on another model avoids paying twice to cache the conversation.

1. **The beta list is copied from the refused request.** Don't rebuild it for the new model: adding or dropping a beta because the model changed breaks the match. A beta, field or message that differs yields the reason `body_mismatch`. Restore whatever changed, or leave out the assistant message that you added.
2. **One `server-side-fallback` or `fallback-credit` beta is present.** These families needn't match between the two requests, but the retry can't go without one.
3. **`fast-mode-2026-02-01` follows the platform's rule.** The Claude API exempts it from matching. Claude Models on Google Cloud (Google managed) requires the retry to leave it out.
4. **`thinking-binding-controls-2026-08-01` matches where it has to.** It is exempt, except on Claude Models on Google Cloud (Google managed) and Amazon Bedrock.
5. **`context-1m-2025-08-07` is on neither request** when the models have a 1M-token context window, because it does nothing for them.
6. **The retry leaves from the place that received the refusal.** On the Claude API and Microsoft Foundry, the token belongs to one organization and one workspace. A client configured for a different one gets a 400 error or the reason `wrong_organization` or `wrong_workspace`. The reason `wrong_platform` likewise reports a token issued somewhere else. In each case, resend from the origin.

A routing layer that balances traffic across workspaces needs attention at step 6: store the originating workspace next to the token and send the retry through it.